The server that vets staff prompts at a courier cooperative accepts calls only when they carry a tenant ID and an access token. Its developer considered placing both in the URL's query string.

Inference hooks, the Claude Enterprise feature that requests an allow or deny verdict from an AI security server, have a control for this. **Custom request headers**, in the endpoint dialog box, holds up to 16 static headers that go out with every verdict request so the server can authenticate the caller. She might add `tenant-id` and `access-token`, with values in printable ASCII, and click **Save**.

Values are stored encrypted and never displayed again; only the names remain visible. She should keep both values somewhere she can find them, because saving any later header change, such as adding a third header, requires typing every value in again.